Running a Claude API integration brings up three recurring questions. What limit currently applies to this tier and model? The Rate Limits reference, `https://platform.claude.com/docs/en/api/rate-limits.md`, has it. Where is the migration guide for a given version? Its URL is on the API versions page, `https://platform.claude.com/docs/en/api/versioning.md`. What does an HTTP error code mean, and how should retries be handled? Meanings and retry guidance are in the Errors reference at `https://platform.claude.com/docs/en/api/errors.md`.